Claude in Amazon Bedrock, in its `bedrock-mantle` form, has AWS running the inference stack and serving the Messages API at `/anthropic/v1/messages`. It is the option to use when AWS has to be the sole data processor. Claude Platform on AWS divides the roles differently: Anthropic operates the stack and acts as data processor for inference inputs and outputs, while AWS processes billing and identity metadata under the marketplace model.